**`COMPACT_PROMPT` and its eight sections**

`COMPACT_PROMPT` is Anthropic's example summarization prompt for compacting a Claude computer use agent's history, published May 13, 2026. It asks for a summary that replaces the conversation and must capture everything needed to continue without re-reading it. Eight sections are required: User Instructions, Task Template (if the workflow is repeatable), Constraints and Rules, Actions Taken, Errors and Fixes, Progress Tracking, Current State, and Next Step. The prompt opens:

```
Your task is to create a detailed summary of this conversation that
will REPLACE the conversation history. The agent will continue working with only this
summary and a few recent screenshots as context.
```